**Our interns get a sandbox workspace. What guardrails can I put on it?** *I'd hate for a runaway loop to drain the whole Claude API organization.*

You can give each workspace its own spend limit and its own rate limits, which protects the organization's workspaces from overuse. A spend limit bounds cost, while rate limits bound usage over a period of time. These settings only restrict: a workspace limit can't raise your organization's limits.

Check your platform before relying on them:

- **Claude Platform on AWS:** per-workspace rate limit configuration isn't available, and the default workspace can't have a spend limit.
- **Claude Models on Google Cloud (Anthropic managed):** spend limits aren't available for the default workspace.